A one-person team maintains a spam-campaign clustering tool for a verified organization and can afford only one large project this season. She has heard that a newer Mythos model exists and worries that the tool's model could be switched off any week.

Three lifecycle details for Claude Mythos 5.1 answer the worry. It was released on September 1, 2026. Its status is Active (verification required), and access is limited to organizations verified through Anthropic's verification programs. Its retirement will come no sooner than September 1, 2027, which is an earliest date and not an announced shutdown day.

What she heard is also true: Claude Mythos 5.2 is the current Mythos model. When she schedules the upgrade, the migration guide from Claude Mythos 5.1 to Claude Mythos 5.2 describes what changes between them.